The head of IT at a hotel group runs Claude Enterprise with one parent organization and a child organization for each brand. She has drafted a checklist for every brand's administrator to switch on a block against connecting work accounts, such as Google Drive, from personal Claude accounts.

That checklist isn't needed. The setting "Restrict verified-domain connectors to your enterprise" applies to the entire Enterprise. It is managed at the parent organization level and applies to all child organizations. Once it is on, only Claude accounts in the Enterprise can connect supported services using an email address on a verified domain. She can turn it on at the parent level as an Owner, a Primary Owner, or a custom role with the Identity & Access permission set to Manage, provided the organization has at least one verified domain.